**Getting past a blocked anonymous join in the Zoom Meeting SDK for Web**

To authorize a join that Zoom has rejected as anonymous, an app built on the Zoom Meeting SDK for Web needs a token in its join call. One route is to have the Zoom API generate an OBF token, also called an App Privilege Token, and send it as `obfToken`. The other is to retrieve the user's ZAK token via `/users/me/zak` and send it as `zak`. According to the Zoom plugin in Anthropic's knowledge-work-plugins repository, the failure these steps resolve carries `meetingStatus` 3 and a message beginning "Anonymous joins are not allowed for this SDK app." Its code is 4012.